A public library has one agent that renews loans in three turns and another that tracks down obscure interlibrary requests over dozens of turns. The developer expects discounted reuse of input to cut both bills by the same proportion.

Prompt caching on the Claude Platform saves more on tasks with more turns, because shorter loops re-read less. Anthropic priced recorded token counts with and without the cache discount, each model at its default effort. On a Claude Managed Agents task set with short sessions, Claude Haiku 5.5 cost 1.7 times as much per task without caching. A small agent that triages bug reports on Claude Sonnet 5.5 cost 7.3 times as much without it.

Those results are internal and directional. The developer enables caching on both agents, expects the larger reduction on the long searches, and measures each agent separately.